**I thought a Claude managed agent could only read the code I give it. Can it actually get changes onto GitHub for a pull request?**

It can. In Claude Managed Agents (beta), you mount the repository in the session's sandbox and connect the agent to the GitHub MCP server, which gives it GitHub tools. With that server, the agent is able to create a branch, commit its changes and push them, and that is how it supports making pull requests.

To set this up, declare the server in the agent's `mcp_servers` with the URL `https://api.githubcopilot.com/mcp/`, and add an `mcp_toolset` entry to `tools` whose `mcp_server_name` matches the server's name. The agent definition holds that URL but no authentication token. Creating pull requests needs a GitHub token with the `repo` scope.